No background tool call should be left open in the history once an async tool loop on the Claude Messages API has stopped. A call that finished but whose final result never went out gets that result written into `messages`. A call still in progress has its work halted and receives a result with `status` set to `failed`. Both steps apply on every kind of exit, whether a request failed or an error interrupted a wait. In Anthropic's Python tutorial for async tools, the function that performs them is `end_running_calls()`.